# Administrator briefing: Claude Code 2.1.247 and 2.1.248

Several changes in these two Claude Code releases concern people who run the tool for an organization.

**Sign-in enforcement.** Version 2.1.247 changed organization sign-in enforcement so that Claude Code exits at start when the administrator's managed settings cannot be read. The exit happens even if host-supplied settings or per-user Windows registry settings exist.

**Settings diagnostics.** Version 2.1.248 added diagnostics for server-managed settings. A warning appears at startup when those settings fail to load. Both `/doctor` and `/status` gained a line that explains the load failure, or explains why the settings weren't fetched: the session uses Bedrock, Vertex or a third-party provider, or a custom `ANTHROPIC_BASE_URL` is set.

**Usage requests.** The `/usage-credits` command, which lets members request a higher usage limit from their admin, was added in 2.1.248 for three groups: Enterprise organizations billed through AWS Marketplace, self-serve Enterprise, and Enterprise trials.

**Organization tips.** The `spinnerTipsOverride` setting grew in 2.1.247 so that an organization can rotate its own tips alongside the built-in ones. The additions were entries of the form `{id, text, cooldownSessions, priority}`, plus `tipsFile` and `label`.

**Runner labels.** A self-hosted runner registers with a label, and the default label is the hostname. Version 2.1.248 added a flag to override it:

```bash
claude self-hosted-runner --client-label <label>
```

The environment variable `SELF_HOSTED_RUNNER_CLIENT_LABEL` is the alternative to the flag.